# Upgrade checklist: moving Ruby code off `files-api-2025-04-14`

An application written while the Claude Files API was in beta may still send the beta header `files-api-2025-04-14`. The Files API, which stores uploaded files so that Messages API requests can refer to them, has left beta, and such code should be migrated. This checklist covers the move for the Anthropic Ruby SDK.

**1. Check the SDK version.** The non-beta interface needs Ruby SDK 1.64.0 or later. Upgrade first if the project is pinned to an earlier release.

**2. Search for the header.** Every occurrence of `files-api-2025-04-14` marks code that should be migrated.

**3. Route file operations through `client.files`.** No beta header accompanies these calls. Five methods are available there: `upload`, `download`, `list`, `retrieve_metadata` and `delete`. Match each old file operation to one of them.

**4. Compare disk uploads with the current form.** A file on disk is passed as a `Pathname` wrapped in `Anthropic::FilePart`, together with its content type. In this snippet, `client` is the application's existing Anthropic client:

```ruby
require "pathname"

file = client.files.upload(
  file: Anthropic::FilePart.new(Pathname("handbook.pdf"), content_type: "application/pdf")
)
```

The `require "pathname"` line belongs in the file that calls `Pathname`. Do not shorten the argument to the bare string `"handbook.pdf"`, because the SDK uploads a plain `String` as the file's contents and does not open it as a path.

**5. Search again.** After the migration, a search for the old header value should find nothing in the file-handling code, and each upload, download, listing, metadata lookup and deletion should start with `client.files`.